The alts-brief skill, part of Anthropic's Claude for Financial Advisors plugin (GitHub repository anthropics/claude-for-financial-advisors), prepares a meeting-ready brief on a client's alternative investments. Its Step 1 gathers the client's alternatives book from three platforms: iCapital, Addepar and CAIS. The skill sends a read, meaning a data request to a connected platform, to all three rather than picking one. Each platform that returns data is used in the brief. The stated reason is that alternatives can come from any of these platforms and some households hold funds on more than one of them.